# Incident review (example): a passing OpenSSL check and a revoked CA

**Setting.** A Claude Enterprise MCP tunnel with the team's own certificates.

**What happened.** An engineer issued a fresh server certificate from a certificate authority (CA) whose `ca.crt` had been on her machine for months. With OpenSSL 3, she ran the trust check, putting one of the routes' hostnames in place of `docs.abc123.tunnel.anthropic.com`:

```bash
openssl verify -CAfile ca.crt -no-CApath -no-CAstore -x509_strict -purpose sslserver \
  -auth_level 2 -verify_hostname docs.abc123.tunnel.anthropic.com tls.crt
```

It printed `tls.crt: OK`, which is the passing result. The hostname and key checks passed too, so she deployed. The tunnel stack looked healthy, yet each request failed.

**Why nothing flagged it.** An Owner had revoked that CA on the tunnel earlier. The OpenSSL commands compare only local files, so they could not reflect the revocation. The proxy gave no warning either, because it can't detect a server certificate that the tunnel doesn't trust.

**The skipped step.** Before the local commands, the SHA-256 fingerprint of `ca.crt` is printed, and an Owner finds it under **Certificates** on the tunnel's page to confirm that the CA is active. Skipping this is allowed only when the CA was added earlier in the same task, which wasn't the case here.

**Remedy.** The fix for an inactive CA depends on the cause. A CA that was never added has to be added. One that was revoked or expired, as here, has to be replaced.

**Follow-up.** The team now runs the complete check, starting with the Owner's lookup, on each server certificate that it issues before deployment. A renewal goes ahead only if the new certificate passes.